A quality engineer at a company that generates software from prompts has to decide what to check whenever a new model arrives. She looks for a working example. Base44, a vibe-coding platform whose app generation engine runs on Claude models, offers one, as described in Anthropic's July 15, 2026 customer story. Base44 runs each new Claude model through evals, meaning evaluation tests, across different app types. These measure three things: latency, cost, and build errors. The team also runs tests like building a Minecraft clone, which shows how a model handles game physics and mechanics. Base44 handed Claude Fable 5 the rebuild of its system prompt, a task previously reserved for its most senior engineers, after the model stood out in this testing.